Sign-in to an internal weather-data server keeps failing from Anneke's Claude Code plugin, and she can't tell whether the fault lies in her plugin or in the server and its token.

The plugin-dev toolkit's MCP authentication reference (anthropics/claude-plugins-official) offers two debugging tools for Model Context Protocol servers. The first is debug mode:

```bash
claude --debug
```

In its output she should look for authentication header values (sanitized), OAuth flow progress, token refresh attempts and authentication errors.

The second is to test authentication separately, outside Claude Code, by calling the endpoint directly. The reference's example uses a `/mcp/health` path:

```bash
curl -H "Authorization: Bearer $API_TOKEN" \
     https://api.example.com/mcp/health
```

That request should return 200 OK. Running it on its own lets Anneke see whether the server accepts her token apart from the plugin.